**Where shared types live in the agent-built app**

Shared types need one authoritative definition, and in this app that role goes to Zod schemas kept in a `shared/` package. Charts rely on Recharts, dragging and dropping on @dnd-kit, and interface components on shadcn/ui, Radix UI and lucide-react. Bundling is done by esbuild through CDK's `NodejsFunction`. These choices describe Canopy, the project that the autonomous agent in anthropics/riv2025-long-horizon-coding-agent-demo builds.